**Q: What exactly gets reprocessed when I hand Claude a new tool by appending a system message instead of editing `tools`?**

Only the appended message. With the `inline-tools-2026-09-15` beta header on the Messages API, a `role: "system"` message can hold a `tool_addition` block whose `tool_definition` carries the tool's full definition. The `tools` array and all earlier messages go out exactly as before, so the prompt cache still hits and the new message is the only new input. Editing `tools` would instead invalidate the cache for the entire conversation, since `tools` comes first in the cached prefix.

There is one exception. If `tools` has no non-deferred tool (a deferred tool is one declared with `defer_loading: true`), the first tool you define by value costs one full cache miss. The feature works on models that support mid-conversation system messages, for example `claude-opus-5-6`.